A request such as "Show me how my resting heart rate has changed over the past three months" depends on a record that goes back far enough, and a newly tracked metric may have too little history for trend analysis. It also depends on the measurement being captured in the first place, which for certain data types takes an Apple Watch or compatible device. Both are reasons for gaps in the health features of Claude for iOS, a US-only beta on Pro, Max, and Ultra plans.